**The script Claude generates keeps misreading my customer lookup's output. Wrong fields, failed parsing. What should I fix first?**

Check two things on your side. In programmatic tool calling on the Claude API, Claude's code receives tool results as strings and deserializes them, so your tool must return string data that can be parsed; JSON works well:

```json
{
  "type": "tool_result",
  "tool_use_id": "toolu_01",
  "content": "[{\"customer_id\": \"C1\", \"revenue\": 45000}]"
}
```

Next, spell out that output format in the tool's description, including the JSON structure and field types, so the generated code knows what to expect. The `content` must be a string or `text` blocks; image, document, and other block types are rejected. This feature requires the code execution tool at `code_execution_20260120` or later.